**Exercise set: undocumented features in the Anthropic Ruby SDK, with solutions**

**Problem 1.** A call to `messages.create` must carry a body parameter that the SDK does not document, and the response holds a property that is undocumented too. Write the call.

*Solution.* Place the parameter in `extra_body` under `request_options:`, then read the property with bracket syntax. Undocumented parameters can be sent to any endpoint this way.

```ruby
anthropic = Anthropic::Client.new
value = "example"
message = anthropic.messages.create(
  max_tokens: 1024,
  messages: [{role: "user", content: "Hello, Claude"}],
  model: :"claude-opus-5-6",
  request_options: {extra_body: {my_body_parameter: value}}
)
puts(message[:my_undocumented_property])
```

**Problem 2.** The extra data belongs in the query string or in a header instead. What changes?

*Solution.* Only the key changes: `extra_query` adds query parameters and `extra_headers` adds headers, and both also sit under `request_options:`.

**Problem 3.** The endpoint itself is undocumented. Can the application call it without giving up authentication and retries?

*Solution.* Yes. `anthropic.request` retains both.

```ruby
response = anthropic.request(
  method: :post,
  path: '/undocumented/endpoint',
  query: {"dog": "woof"},
  headers: {"useful-header": "interesting-value"},
  body: {"hello": "world"}
)
```

**Problem 4.** In Problem 1, suppose `extra_body` contains a key named `max_tokens`. Which value takes effect?

*Solution.* The one in `extra_body`. An entry in `extra_query`, `extra_body` or `extra_headers` overrides the documented parameter of the same name, so the `1024` would be replaced. This is a security concern: whoever controls those hashes can change documented settings, and for that reason they must be filled only with trusted input data.